To trim its cloud bill, a brewery wants to tear down a bucket and key that its menu-pairing app vendor detached from its account yesterday. It emails the vendor for a go-ahead.

The vendor should say no for now. It serves Claude through Enterprise Frontier Safeguards (EFS), in beta, on Claude Models on Google Cloud (Google managed). The brewery is an end customer holding its own key and bucket, which the vendor manages on the brewery's user profile with the beta data controls API.

A change made through that API, whether replacing, removing, or turning off a key or bucket, does not release the resource. Its holder must keep it working in Google Cloud, because Anthropic still needs it for data that is already stored. Anthropic's guidance titled "Keep an old key or bucket working" gives the duration, and the vendor passes that along to the brewery.